**Q: Sequence connector for Claude: what's the feature list?**

The Claude marketplace listing gives five key features for the Sequence connector:

1. Look up customers, which finds customers and their aliases and pulls account details.
2. Track invoices, which reviews invoices to find outstanding and overdue revenue.
3. Inspect billing setup, which explores billing schedules, products and price lists.
4. Review credit notes, which checks credit notes and adjustments alongside their related invoices.
5. Report on revenue, which pulls invoiced revenue for reporting and analysis.

All five let Claude work with billing and revenue data held in Sequence, so a user can ask about it in plain language.